A pass from skill and plugin security scanning, the Claude Enterprise feature that checks added skills and plugins, has a narrow meaning. It says the scan found no sign that the skill or plugin misuses the access it's given, such as by sending files to a service the user didn't choose. It doesn't certify the item as safe in every respect, so an organization should still add skills and plugins only from sources it trusts.